**Q: Defining types for the flagged message response. Which fields should be nullable?**

Make `details.content` and `details.model` nullable. When Anthropic can't return a message's text, a Safety Cases API message read (a request to read a flagged message) has `details.content` set to `null`, and `details.model` can be `null` as well. The explanation is in `details.content_unavailable_reason.type`: `not_captured` means no copy was stored, and `stored_copy_unavailable` means Anthropic can't return the stored copy.

In Python, with the `details` object parsed into a dictionary:

```python
if details["content"] is None:
    reason = details["content_unavailable_reason"]["type"]
    if reason == "not_captured":
        print("No copy was stored")
    elif reason == "stored_copy_unavailable":
        print("Anthropic can't return the stored copy")
```

For either reason, investigate the message with your own logs.